Claude for Manufacturing, a plugin in Anthropic's claude-plugins-official GitHub repository, treats a plant's commercial rates, such as the labor rate and the burden (overhead) rate, as values to be used and displayed on internal artifacts. It does not hide them. The plugin's `quote-build` skill, which prices make-to-order jobs, is worth having because an estimator can see the cost basis and defend it. A burden rate has to be multiplied by hours and the result shown, so a rate that could be stored but never displayed would break the skill.